Your internal organization can't double as the home for customer traffic that's free of protected health information (PHI) when you offer Enterprise Frontier Safeguards (EFS) on Claude Platform. That traffic needs an organization of its own. Look in the Verification Portal first: when it offers an organization for customer use, you can either create a new one there or link one. When it doesn't, the request goes to your Anthropic account team. Whichever route applies, the organization's setting is **Customer use**.